**Claude Mythos Preview and Claude Fable 5: old thinking kept or dropped between turns?**

Kept, on both. By default the Claude API retains thinking blocks from previous assistant turns on these Fable and Mythos models:

- Claude Fable 5.2, Claude Fable 5.1, and Claude Fable 5
- Claude Mythos 5.2, Claude Mythos 5.1, Claude Mythos 5, and Claude Mythos Preview

Plan for the space this takes. Retained thinking counts toward the context window like any other input tokens, and it is billed as input in later requests. Should you want it removed on one of these models, thinking block clearing overrides the default.